A catering company's operations lead wires up a no-code automation tool that can only send raw HTTP requests. She needs four blocks for managing the menu-costing assistants: add one, show them all, open one, and change one. The fourth has her hunting for a dedicated update address.

In Claude Managed Agents each assistant is an agent, a persisted, versioned object that holds the model, system prompt, tools, MCP servers and skills. Two paths cover all four blocks:

```
POST /v1/agents        create an agent
GET  /v1/agents        list agents
GET  /v1/agents/{id}   read one agent
POST /v1/agents/{id}   update one agent
```

Updating uses `POST` on the same path as reading. An update that changes the agent creates a new immutable version, and omitted fields are preserved. Array fields such as `tools` are replaced wholesale, so the update block must send the complete list.